**What actually happens, step by step, when I use the Deploy on AWS plugin from the Claude marketplace?**

Deploy on AWS runs a guided workflow of five stages, and all of them take place inside your editor:

1. It analyzes your codebase.
2. You receive recommendations for AWS services.
3. You get monthly cost estimates.
4. It generates Infrastructure as Code, meaning code that defines the cloud resources, as CDK or CloudFormation.
5. It executes the deployment.

In that order, the service recommendations and the monthly estimates both arrive before the infrastructure code is generated and before the deployment is run.